The prerequisites for using Claude Code with Claude Platform on AWS, the Anthropic-operated Claude API with AWS authentication and billing, are these:

* An active subscription through AWS Marketplace.
* A workspace in the AWS-linked Anthropic organization, along with its workspace ID.
* Either an IAM principal permitted to invoke the Anthropic service or an API key scoped to the workspace.
* For SigV4 authentication, AWS credentials in the environment, in `~/.aws/credentials`, or from an attached IAM role.

The AWS CLI is required only for the SSO login flow.